With both an access token and `ANTHROPIC_API_KEY` set, the SDK and the `ant` CLI choose the API key. By default, API keys cannot perform Admin API sensitive actions such as inviting someone to a Claude Console organization, so the request fails even though a token is available. The fix is to unset `ANTHROPIC_API_KEY` and use the access token. This failure shows up as a 403 whose `error.details.error_code` is `api_key_sensitive_actions_disabled`.